**How do I predict which of our organizations pick up the Compliance API when we sign up for EFS on Claude Platform on AWS? Should I trace the org tree?**

Trace your Verification Portal profile (portal.anthropic.com) instead. When you accept the terms for Enterprise Frontier Safeguards, which is in beta, the Compliance API turns on for the accepting organization and for every other eligible organization linked to that profile. Linking an organization afterward doesn't keep it out, since it can get the Compliance API too. The parent-organization tree isn't the path: if the Claude Console organization has a parent, neither that parent nor the other organizations beneath it receive the Compliance API through that relationship.